# Why Chunking Decides the Quality of a RAG Pipeline

Retrieval Augmented Generation (RAG) is a pattern in which an application retrieves relevant pieces of its documents and inserts them into the prompt sent to a model, such as Claude on Google Cloud's Vertex AI. The pieces are called chunks, and the act of breaking documents into them is text chunking. It ranks among the most critical steps in the pipeline, since the way documents are divided directly affects the quality of the whole system. When the strategy is poor, irrelevant context lands in the prompt and the AI can give completely wrong answers.

A single ambiguous word shows the risk. Picture one document with a section on medical research and another on software engineering. A user asks, "How many bugs did engineers fix this year?" If the document was chunked badly, retrieval might return the medical material, only because the word "bug" appeared there with a different meaning.

Good chunking therefore aims at two properties. Each chunk should keep semantic coherence, meaning that its content belongs together, and it should supply meaningful context at the moment it is retrieved.

Three primary strategies pursue that aim, each with its own advantages and trade-offs:

- **Size-based** chunking cuts text into strings of equal length.
- **Structure-based** chunking follows the document's layout, splitting on headers, paragraphs or sections.
- **Semantic-based** chunking uses natural language processing (NLP) techniques to group related sentences or sections.